Forming a new MCP group takes less overhead when the charter's structure already exists, and community members can follow how any group operates when all charters share a shape. A common structure also makes each group answer the critical governance questions and holds it accountable through what it has explicitly written down. These four benefits are the rationale for the standardized charter template that SEP-2149, a Final Model Context Protocol process proposal created 2025-01-15, sets for Working Groups and Interest Groups.